An administrator may notice that Claude Code ignores most of a `managed-settings.json` file on a machine that also receives remote settings, yet still honors a few of its keys, such as `forceRemoteSettingsRefresh`. That is expected: most keys come from a single managed source chosen by rank, while certain keys are read from every admin source (remote settings, the macOS plist or HKLM policy, and managed settings files, but never the user-writable HKCU registry). This behavior belongs to `"first-wins"`, the default value of `managedSourcesBehavior`.